A user who arrives in Claude or Claude Console with an unexpected role, in an organization using just-in-time (JIT) or SCIM provisioning with roles driven by groups, calls for a check on both sides of the integration. On the Identity Provider side, the administrator confirms that the person sits in the intended group. On the Anthropic side, the administrator opens the Organization and access settings and confirms that this group points to the right role in the group mappings.